**`user.custom_tool_result` in a loop that follows workflow runs**

`user.custom_tool_result` carries the client's answer to an `agent.custom_tool_use` in Claude Managed Agents (beta). While following dynamic workflow runs, send it as soon as a call with `evaluated_permission` `allow` arrives. A 400 refusal should be logged, after which the loop continues. In Python, `call_tool` is the client's own function:

```python
case "agent.custom_tool_use" if event.evaluated_permission == "allow":
    result = call_tool(event.name, event.input)
    try:
        client.beta.sessions.events.send(
            session.id,
            events=[{
                "type": "user.custom_tool_result",
                "custom_tool_use_id": event.id,
                "content": [{"type": "text", "text": result}],
            }],
        )
    except anthropic.BadRequestError as error:
        print(f"Answer to {event.name} refused: {error.message}")
```